Quantitative binding and functional data against biological targets, recorded for bioactive drug-like compounds, make up the content of a resource that Claude can reach through a connector in the Claude marketplace. The marketplace entry calls it "a manually curated resource of bioactive drug-like compounds". This resource is the ChEMBL Database, and the connector that opens it to Claude is the ChEMBL Connector.